**Design Note: Organizing a Governance Reading List for Claude Cowork**

**Purpose.** This note proposes how an Enterprise organization's rollout team can group its reference reading before launching Claude Cowork. It sorts the material by the question each item answers.

**Group 1: Which controls can we apply?** Four controls each have a Help Center article. IP allowlisting restricts access. Tenant restrictions can be enforced. Spend limits can be managed for groups. Instructions can be set for the organization.

**Group 2: How do we handle unified Claude?** The Help Center explains how to set up and manage the new unified Claude experience for an Enterprise organization. Pair that article with the guide on security best practices for Claude Cowork and unified Claude.

**Group 3: How are Claude for Excel, PowerPoint, and Word built?** Their architecture overview exists in an Anthropic first-party version and a third-party platforms version. List the one that fits the organization's setup, and write the version label next to the title so that readers do not confuse the two.

**Group 4: What have other organizations done?** Four customer guides belong here. HubSpot product and marketing leaders speak about scaling Claude Cowork. Zapier's guide shows its marketing and engineering teams delegating real work to Claude Cowork. A venture fund of $2 billion made Claude Cowork its shared firm infrastructure. Jamf, using Claude Enterprise in AWS Marketplace, reached 89% active usage in eight weeks.